With the other side still handing over documents in batches, a junior counsel at an insurer is asked whether the case timeline can be treated as the full record. He needs an accurate answer for his manager.

The answer is no. The /chronology skill in Anthropic's litigation-legal plugin, in the GitHub repository anthropics/claude-for-legal, does not guarantee completeness, because a chronology is only as good as its sources. The skill gives an example: if the eDiscovery production, the electronic documents turned over in the case, is ongoing and only 20% has landed, the chronology reflects that portion alone. Its instruction to Claude on this point is short: "Name the limitation." The junior counsel should tell his manager that the timeline covers what has arrived so far and may change as more documents land.